**Q: I've heard that asking Jira Cloud search for `"*all"` fields is slow. True? What are the other choices?**

True. The endpoint reference in the `jira-api` skill of Anthropic's anthropics/claude-tag-plugins repository marks `"*all"` as slow. In the body of a JQL search (a Jira issue query sent to `/rest/api/3/search/jql`), `fields` controls what is returned, and the other choices are `"*navigable"` or an explicit list of fields.

The separate `expand` setting can include `changelog`, `renderedFields`, `names`, `schema`, `transitions` and `editmeta`. It is written as one comma-delimited string.

```json
{
  "jql": "...",
  "fields": ["summary", "priority"],
  "expand": "renderedFields,transitions"
}
```